**How self-hosted Claude Managed Agents is divided between server, workers and provider**

Self-hosted Claude Managed Agents moves the operation of the agent platform onto your own infrastructure. Three things become yours to run: the server, the database that it uses, and the sandboxes in which agent tools execute. Workers are programs that pick up work from the server and carry out the agent's shell and file tools inside those sandboxes. A team that wants this deployment model asks its Anthropic account team for access.

The server does not answer model calls itself. It hands them to an inference provider, meaning the service that produces the model's replies. Out of the box that provider is the Claude API, and you can configure a different one.

Your choice of provider determines whether the server talks to Anthropic directly. A direct connection to Anthropic exists only when the Claude API is the provider. Microsoft Foundry works differently: the server opens its connection to Microsoft Foundry, yet the model behind it is still operated by Anthropic, and Anthropic still processes the calls. The lack of a direct connection therefore does not mean that Anthropic is absent from the path.

Each model call delivers the conversation up to that point to the provider. That includes the prompts, the inputs given to tools, and the results that tools returned. When a worker runs a shell command in your sandbox and its output becomes a tool result, that output is part of what later model calls carry.